**Q: I haven't connected QuickBooks or anything else, and all I have is a sales CSV. I assume that gets me a stripped-down report from the report-builder skill?**

Not because of the missing connectors. According to the reference for the report-builder skill in Anthropic's Small Business plugin, a report built without connectors produces exactly the same shape of report spec, the saved definition of a report. Nothing about the report is degraded except where the data itself is missing.

The skill's sample product profitability spec is built from an uploaded sales CSV. Its metrics are tagged `[uploaded sales CSV]`, and its Sources field reads "uploaded file — monthly sales export". The limit in that sample comes from the data: without a COGS (cost of goods sold) column, margin is unavailable.